Playout scripts for a regional TV broadcaster live on a Git host whose name resolves to an internal network address. The hostname is on the server's allowed list, with its port, but the agent's repository still can't be reached.

By default, a self-hosted Claude Managed Agents server connects only to the public addresses of a Git hostname. A host at a private address needs two entries:

- In `git.allowed_hostnames`, the host as usual, for example `git.example.com:8443`.
- In `git.private_hostnames`, the same host without a port: `git.example.com`.

The second list holds hostnames from the first list that resolve to a private address, so it doesn't replace the first. It also has no environment variable. The broadcaster's engineer must put it in the YAML settings file (`compose.config.yaml` for Docker Compose, or the `server.config` Helm value on Kubernetes) and restart the servers. Hostnames left out of `git.private_hostnames` remain limited to public addresses.